A consultant inherits a half-finished Windows meeting bot built on Zoom Windows SDK v6.7.2.26830. He wants a checklist of the callbacks that the meeting listener class must have.

The Windows build-errors guide in the partner-built Zoom plugin for Claude (anthropics/knowledge-work-plugins) gives one for the `IMeetingServiceEvent` interface at that SDK version. It marks eight methods as required by all versions:

```cpp
class MyMeetingListener : public IMeetingServiceEvent {
public:
    // Required by ALL versions
    void onMeetingStatusChanged(MeetingStatus status, int iResult) override;
    void onMeetingStatisticsWarningNotification(StatisticsWarningType type) override;
    void onMeetingParameterNotification(const MeetingParameter* param) override;
    void onSuspendParticipantsActivities() override;
    void onAICompanionActiveChangeNotice(bool isActive) override;
    void onMeetingTopicChanged(const zchar_t* sTopic) override;
    void onMeetingFullToWatchLiveStream(const zchar_t* sLiveStreamUrl) override;
    void onUserNetworkStatusChanged(MeetingComponentType type, ConnectionQuality level,
                                   unsigned int userId, bool uplink) override;
};
```

The guide requires every pure virtual (`= 0`) method to be implemented, and a missing one leads to error C2259, "cannot instantiate abstract class". A further method, `onAppSignalPanelUpdated`, is required in addition when `WIN32` is defined.